**Q: Is there a template-based way to start a Claude Motion animation instead of asking in a chat?**

Yes, through the Artifacts tab. Claude Motion (beta on Team and Enterprise plans) lets you begin there in three steps:

1. Open the **Artifacts** tab.
2. Pick a Motion template.
3. Describe the animation you want.

For the description, something like "Make a short walkthrough of the setup steps for new customers" works. Claude builds the animation from what you describe, as code that animates text, charts, shapes, and images. The animation is saved in that same Artifacts tab, so you can find it there later.